`marketing-email-testing` is a skill that ships with Proxy Mail QA, a test-inbox plugin in the Claude marketplace. It tests an app's marketing and offer emails. Among the things it covers are welcome coupons and checkout, one offer per person, unsubscribing that sticks, consent rules by country, and the timing of a welcome series.